Which approach should an auto-insurance claims assistant on Claude Fable 5.2 take to the dozens of damage photos in one conversation? Under preserved thinking, the Claude API checks each `thinking` block against earlier messages, so removing an old photo on the client costs the reasoning after it. The options rank as follows.

1. Downscale each photo at ingestion, so that keeping all of them is affordable. Only this option loses nothing.
2. Return generated or fetched images inside the `tool_result` of the tool that produced them, since server-side context editing can clear old tool results without a client edit.
3. If a client-side cap on user-turn images is unavoidable, make it deterministic and strip to the cap minus a headroom. Each crossing is still an edit.

A Files API `file_id` is for content whose bytes would drift between turns. It leaves token cost unchanged and is not a cap.